# Thinking in exit addresses: how to decide what goes on a Claude IP allowlist

Every covered request to a Claude Platform or Claude Enterprise organization arrives from some public IP address. With IP allowlisting (beta) turned on, Anthropic compares that address with the organization's list and denies the request when it isn't allowed. Building the list therefore means finding the address that each system's traffic leaves its network from. Private ranges such as `10.0.0.0/8` don't belong there.

An organization usually has many exits. Data centers, CI systems, offices, VPNs, proxies, and the workers of self-hosted sandboxes all count, and each should be listed with its public IPv4 and IPv6 addresses before the allowlist is enabled. A shared proxy deserves thought: once its address is listed, someone with a leaked key or stolen sign-in could potentially use that credential through the proxy.

The settings page verifies just one exit. On save, it tests the address of the person saving, which is why that person's network has to be included. Servers, teammates, and tomorrow's address go untested, and home and mobile addresses can often change without notice.

The remaining exits are verified by observation. A missed address appears as a 403 `permission_error`; from the Messages API, the message reads:

```
Your IP address isn't in this organization's allowed range.
```

Busy services reveal a gap quickly, while a job scheduled daily or weekly reveals it only on its next run, so monitoring has to include those jobs. Add each missed address as it turns up. Claude Enterprise organizations should also ask users on every network to confirm that Claude still opens.